# Design note: security posture of a Claude Desktop bootstrap server

**Context.** A bootstrap server is the HTTPS endpoint from which Claude Desktop fetches a user's managed configuration. The app places full trust in it. Inference credentials, the egress allowlist, MCP servers and all remaining keys of the published schema can be set by its response, so a breach of the endpoint is handled as a breach of credentials.

**Network placement.** Because responses can contain inference credentials, an endpoint with missing or weak access checks gives them to anyone able to reach the URL. The service therefore belongs on a private network: a VPC, the corporate intranet, or behind a zero-trust access proxy. The public internet is unnecessary, since only managed devices have to reach it.

**Request handling.** Each call passes two separate gates.

| Gate | Question | Check | On failure |
| - | - | - | - |
| Authentication | Who is calling? | Bearer token signature against the identity provider's JWKS (its published signing keys), plus `iss`, `aud` and `exp` | `401` |
| Authorization | May this caller have a configuration? | Identity claim looked up in the directory | `403` |

The second gate is needed because a good token establishes identity and says nothing about entitlement. Its decision must not rest on `email` or `preferred_username` alone. Those claims are mutable, and tokens for guest or external-identity users may not include them.

**Operations.** Deployment rights are limited to a restricted set of people, every response is logged, and the service receives the same hardening as any other system that issues secrets.